A brand protection manager at a furniture company finds the company's catalog photos copied onto another site. She wants to ask the host to remove them and wants to know what she will be asked along the way.

She runs send mode of the takedown skill in the ip-legal plugin, part of Anthropic's anthropics/claude-for-legal repository:

```
/ip-legal:takedown --send
```

The skill walks through the steps in order: identifying the copyrighted work, identifying the infringing material, a fair-use gate (*Lenz*), good-faith belief, and accuracy and authority. A gate is a checkpoint that must clear before the work continues. The skill then drafts the DMCA §512(c)(3) takedown notice, runs a loud perjury / §512(f) gate before delivery, and writes the output. It builds in these checks because a takedown is a sworn statement under penalty of perjury that pulls content with no judicial review.